**Decision guide for product owners in the requirements and design play**

Four choices come up once you have approved intent.md, the file stating what is being asked for, under Claude Academy's AI-native SDLC playbook.

**Should you write the spec yourself?** No. Claude takes the approved intent.md and drafts spec.md, covering both requirements and design, under your organization's skills for brand, security, compliance and UX. Your job is the review. A good result gives engineering something to plan against and flags its areas of concern.

**Is the change front-end work?** If so, mock up the design in Claude Design, which is in beta, working from the accepted intent.md. Iterate on the mock there, and export it to Claude Code when it is time to build.

**Manual run, slash command or automated job?** The playbook treats these as a sequence:

| Stage | What runs the pass |
| :-- | :-- |
| First | You send the prompt by hand |
| Next | An organization-level slash command that codifies the prompt |
| Last | A non-interactive job that fires on the merge when intent.md is accepted in the intent home, loads the organization's skills and commits spec.md as a pull request |

At the last stage you first touch the work when you review it.

**Who approves the move to build?** You do, however the spec was generated. The decision on whether the spec and intent progress always rests with a human teammate. Bring in a technical lead when your organization classes the change as higher risk. Your acceptance of the spec is the event that starts the plan mode play in Stage 3: Build.